Does Anthropic receive customer names when a platform checks who is eligible for Enterprise Frontier Safeguards (EFS)? The check transmits no customer's name and no customer list, and it takes place on the platform's systems. A platform may carry it out with its own tools by following the rules in the script's instructions. It may also run the tool those instructions accompany: the matching script from the Anthropic account team.